**Managed Agents versioning as a feature flag**

Agent versioning in Managed Agents can effectively serve as a feature flag. Each session chooses its agent version, so a service can send a fraction of its traffic to a new version and leave the rest on the current one. For higher-stakes agents this is the recommended step before a full promotion: route part of the traffic, compare the results from the two versions, and then move all callers to the new number.